The `thinking` parameter and the `tools` parameter can appear together in one Claude API Messages request. Thinking is the reasoning Claude does before it answers, and tool use lets Claude call functions that the developer defines. With both active, a model such as Claude Opus 5.6 can reason about which tool to select and about how to process what the tool returns. Two limits apply: manual extended thinking (`type: "enabled"`) restricts `tool_choice` to `auto` or `none`, and the last assistant message's `thinking` blocks must be sent back during tool use.